**Q: I've written support docs for years and I always spell out the full menu path and tell readers what they should see after each step. Does Anthropic's /kb-article skill agree with that for how-to articles?**

Yes, both habits are among its best practices. The `/kb-article` skill in the customer-support plugin recommends including the specific navigation path, with the example "Go to Settings > Integrations > API Keys". It also recommends mentioning what the user should see after each step, such as "You should see a green confirmation banner". Two more practices apply to how-to articles, the type that gives step-by-step instructions for a task. Each step should start with a verb, and the writer should test the steps or verify them against a recent ticket resolution.